**Which URL do I register with Anthropic for SPIRE, and what has to match it?**

For Claude API Workload Identity Federation (WIF) in `discovery` mode, you register one URL as the federation issuer, and two SPIRE settings have to agree on it.

The first is `jwt_issuer` on SPIRE Server. Its value is written into the `iss` claim of every JWT-SVID, the signed identity token SPIRE issues to workloads. The second is the `domains` list of the OIDC Discovery Provider, the helper service that publishes the discovery document and signing keys (JWKS). That list sets which host serves them.

For example, `jwt_issuer = "https://oidc-discovery.prod.example.com"` pairs with `domains = ["oidc-discovery.prod.example.com"]`, and `https://oidc-discovery.prod.example.com` is the URL you give Anthropic.